**A replace that collides with other organization changes**

If other changes to an organization are underway while a request tries to overwrite its IP allowlist, the write is not saved and the request should be sent again. The Claude API signals this with status 409 from the beta Replace IP Allowlist endpoint, `POST /v1/organizations/ip_allowlist`. The code that identifies this situation, found in the response body at `error.details.error_code`, is `ip_allowlist_busy`.